Growers message an agriculture app about everything from tomorrow's frost risk to a full crop-rotation plan. The app runs on Claude Models on Google Cloud (Anthropic managed), and its developer maintains two code paths, one "fast" and one "careful," with a keyword filter choosing between them.

Adaptive thinking suits this mixed traffic: Claude decides for each request whether to think and for how long. On Claude Models on Google Cloud (Anthropic managed), both the Messages API and Managed Agents offer it on:

- Claude Fable 5.2, 5.1 and 5
- Claude Mythos 5.2, 5.1 and 5
- Claude Opus 5.6, 5.5, 5, 4.8, 4.7 and 4.6
- Claude Sonnet 5.6, 5.5, 5 and 4.6
- Claude Haiku 5.5

One Messages API path with `thinking` set to `{"type": "adaptive"}` serves both kinds of question. Managed Agents always has adaptive thinking on.